List Federation Rule Workspaces is an endpoint of the Claude API that reports which workspaces a particular federation rule is enabled in. It is a GET request, and the rule is identified by its ID in the URL path:

```
GET /v1/organizations/federation_rules/{federation_rule_id}/workspaces
```

The caller must hold an OAuth access token with the `org:admin` scope. Only explicit per-workspace enablements are included in the result.